An airline caterer's AWS engineer asks its menu-planning vendor which workspace IDs to list while creating an encryption key. The vendor, which builds on Claude Platform, hasn't created the caterer's workspace yet.

No workspace IDs are needed. For a customer-held key under Enterprise Frontier Safeguards (EFS), the customer follows Anthropic's AWS KMS guide with two changes. The key isn't limited to specific workspaces, and the key policy's `StringEquals` block is replaced with this one:

```json
"StringEquals": {
  "kms:EncryptionContext:anthropic:org_uuid": ["<ORGANIZATION_UUID>"],
  "kms:EncryptionContext:anthropic:user_profile_id": ["<USER_PROFILE_ID>"]
}
```

The vendor fills in both placeholders before sending the instructions: the UUID, without `org_`, of the organization that carries its customers' traffic, and the caterer's user profile ID. Once the key exists, the engineer sends back its ARN.